**Single posts and JSON-based campaigns in Postiz: a comparison**

The Postiz plugin for Claude Code, a social media automation tool listed in the claude.com plugin marketplace, supports two ways of publishing. One is the simple single-post workflow, and the other is the advanced campaign based on JSON, a structured data format.

| | Single-post workflow | Campaign |
|---|---|---|
| How the listing describes it | Simple | Advanced, JSON-based |
| Example prompt from the listing | "Upload this image and create a post with it on Instagram" | "Create a multi-platform campaign with a main post and follow-up comments" |

Five options are named for campaigns: custom delays, draft mode, URL shortening, tags and batch operations. The listing's own claim is that supporting both approaches makes the plugin well-suited for automated social media management at scale.

Other features are described for the plugin as a whole. Postiz can post to several platforms with a single command. It builds threaded posts, in which follow-up comments come after a main post and media can be attached per comment. Publishing can be scheduled with precise timestamps. Four kinds of media can be uploaded: images, videos, audio and documents.

The plugin's suite of CLI (command-line interface) commands is not limited to creating multi-platform campaigns. It also includes commands that discover the social media accounts a user has connected and commands that monitor post performance. Postiz tracks analytics both for platform-level engagement and for the engagement of individual posts.